Anthropic describes the lifecycle of a Claude model with four terms. **Active** means the model is fully supported and recommended for use. **Legacy** means the model will no longer receive updates and might be deprecated in the future. **Deprecated** means the model is still functional but no longer recommended, and Anthropic has named a recommended replacement and assigns a retirement date. **Retired** means the model is no longer available for use, so requests to it fail.